Tomás deployed his code-review agent, built with the Claude Agent SDK, into a cluster where all outgoing traffic is blocked unless someone adds a rule. The agent cannot reach a model, and the network team has asked him for a list of destinations to open.

The first entry is outbound HTTPS to `api.anthropic.com`, which the Claude Agent SDK needs in order to call the model. Had his company been running on Amazon Bedrock or Google Cloud's Agent Platform, that entry would instead be the provider's regional endpoint. The list does not end with the model connection. His agent also uses MCP servers and external tools, and the container needs outbound access to each of those endpoints too. Tomás therefore sends the network team the model endpoint plus the address of every MCP server and external tool the agent calls.